**`slack_parent_channel` setting source in Claude Tag**

`type: "slack_parent_channel"` is one variant of the entries in a Claude Tag `sources` object, which records where each setting comes from in the beta Claude API. It means that the value comes from the channel a code channel was started from. The parent is identified by `slack_channel_id`, which starts with `slch_`. A parent channel contributes only two settings: `instructions` and `environment_id`.